**Q: I'm seeing `Bash=742;Read=9` in a Claude Code header. What is it and how do I parse it?**

That's `x-claude-code-prev-tool-durations`, a gateway hint header (Claude Code v2.1.273 or later, enabled at a custom base URL with `CLAUDE_CODE_GATEWAY_HINT_HEADERS=1`). It gives the measured run time of the tool calls whose results the request carries, as `<name>=<ms>;<name>=<ms>`. Claude Code sends it on the next request of the same conversation after a batch of tool calls, from the main session or a subagent. There is one entry per tool call that ran, in whole milliseconds, in the order results were collected. The cap is 32 entries and 4 KB, keeping the first entries. Split on `;`, then on `=`, and percent-decode each name.